**`nested: inherit` and subdirectory policies in Claude Approvals**

In a Claude Approvals rule, `nested: inherit` makes the rule also apply under policy files in subdirectories of the GitHub repository. A root rule with `paths: ["**"]` and this setting therefore still holds in a directory that has its own policy file. One exception exists: a parent policy file can bypass the rule with `nested: bypass`.

```yaml
    paths: ["**"]
    nested: inherit
```